During a tidy-up, an administrator at a product-catalog enrichment company archives a Claude workspace that looks unused. Customers' credentials stop working, even ones issued minutes earlier.

The tokens ran in that workspace. In Claude Platform OAuth (beta), a `billing:attribution` connection bills a customer's Claude organization, and several events revoke its tokens, the current access token included:

- The workspace that the tokens run in is archived.
- The customer or the app unlinks.
- The app revokes one of the connection's tokens at the revocation endpoint.
- The customer approves a new authorization request with different scopes for the same user profile and the app exchanges its code, so the new connection replaces the earlier one.
- A refresh token that was already replaced is sent again more than 30 seconds later.

An unexpired `expires_in` therefore doesn't prove that a token still works.